**Q: I never listed our gateway or `api.anthropic.com` as allowed hosts because Claude Desktop adds them itself. Now an http hook can't reach the gateway. What changed?**

The automatic additions ended. For third-party (3P) deployments, Claude Desktop v2.37337.1 (2026-10-13) changed which hosts the agent's tools reach automatically. It stopped adding these to `coworkEgressAllowedHosts` for you:

- your inference provider's host
- your gateway's host
- your OTLP collector's host
- `api.anthropic.com`

List any of them yourself in `coworkEgressAllowedHosts` if your agents' shell commands, web fetches, or http hooks call them. In your case, add the gateway's host.